`strictPluginOnlyCustomization` is a Claude Code key, readable only from a managed source, that blocks skills, agents, hooks and MCP servers from user and project sources. A value of `true` locks all four of those surfaces, while an array names which ones to lock. Putting the key in user or project settings files does nothing.

```json
{
  "strictPluginOnlyCustomization": true
}
```